# Questions about error `-32021` in Claude connector file transfers

These answers concern MCP servers that use the experimental `io.modelcontextprotocol/files` extension, where a tool call can declare that the client supports `upload`, `download`, both, or neither.

**When does a missing `upload` declaration require the error?**
It does when the server advertises `upload`, the call doesn't declare it, and a file argument (one that takes a user's file) has a `size` above 0 with no `data`. The server returns `-32021` and leaves the tool unrun.

**What is `data`?**
It is the extension's field for placing a file's bytes in the call itself. Claude omits it from any call that declares `upload`.

**Is a missing `download` declaration also an error?**
Not always. The server responds without a download target, the object that would tell Claude where to get the file. In `content`, it states that no file was delivered and, if it can, where the user can get the file. Only a tool that can't work without the download returns `-32021` and doesn't run.

**How does the client learn what was missing?**
The error names it in `data.requiredCapabilities`. For a missing upload capability, the error's `data` looks like this:

```json
{
  "requiredCapabilities": {
    "extensions": { "io.modelcontextprotocol/files": { "upload": {} } }
  }
}
```

**How is the error sent?**
On a call of MCP revision 2026-07-28, it is a JSON body with HTTP status `400`.